**`exchangeRequiredFields` query**

`exchangeRequiredFields` is the GraphQL query that the tres-wallets-upload skill, part of the TRES Finance plugin for Claude Code, uses to fetch the credential fields for an exchange once the user has selected it. Its `requiredFields` field takes an `exchangeName` argument, which must be the exchange's `id` value in lowercase:

```graphql
query ExchangeRequiredFields {
  exchangeRequiredFields {
    requiredFields(exchangeName: "<exchange_id_lowercase>") {
      name
      type
      description
      mapping
    }
  }
}
```

Each result carries `name`, `type`, `description` and `mapping`.